**Q: I always mean to tell Claude Code "run the tests and the linter before you finish," and about half the time I forget. Any fix besides a better memory?**

Move those checks out of your prompt and into hooks. Test, lint and type checks wired as Claude Code hooks fire on every run, whether or not you remember to ask for them.

Two hooks cover it. A stop hook runs your tests and refuses to end the turn on a failure. A post-tool-use hook lints and type checks after every edit. Have each one finish with `exit 2` when it finds a problem, so that the failure is fed back to Claude, which reads it and fixes it without being asked.